# Team memo: which Claude Code setups show our mod

We are shipping a mod, a Claude Code plugin whose hooks run inside Claude Code and draw a pane. Here is what to expect on each setup the team uses.

| Setup | Hooks run | Pane shows |
| :- | :- | :- |
| `claude` in a terminal, an editor's integrated terminal, or the JetBrains plugin | Yes | Yes |
| Desktop app Code tab, outside WSL and SSH sessions | Yes | Yes, except elements marked terminal-only |
| VS Code extension chat panel | Yes | Yes, subject to extension version requirements and limits |
| Desktop app, WSL session | No | No |
| Desktop app, SSH session, mod installed only on your computer | No | No |

The two "No" rows have different causes. WSL sessions in the Desktop app have no plugins available, and a mod is a plugin. In an SSH session, Desktop doesn't copy the hooks of a locally installed mod to the remote machine.

Some of Claude Code's built-in mods have their own, narrower conditions, which explains differences you may notice between setups:

* `/diff` is taken over by `cc-plugin-diff`, which draws its pane in interactive terminal sessions. Anyone who disables that mod in `/plugin` keeps the `/diff` command, now answered by Claude Code's built-in version.
* `/plan` is taken over by `cc-plugin-plan` in some terminal sessions in fullscreen mode. It puts Claude's plan in a sidebar that accepts your comments. If you prefer plan mode, disable the mod in `/plugin`.

Check your version before reporting a problem. Mods need Claude Code v2.1.287 or later in the terminal (`claude --version`) and v2.1.286 or later in the Desktop app (`/status` in a local Code tab session).